A self-hosted Claude Managed Agents server has seven email settings for risk detection alerts, and each one has a matching environment variable.

| Setting | Environment variable |
| --- | --- |
| `mail.host` | `CMA_MAIL__HOST` |
| `mail.port` | `CMA_MAIL__PORT` |
| `mail.from` | `CMA_MAIL__FROM` |
| `mail.recipients` | `CMA_MAIL__RECIPIENTS` |
| `mail.username` | `CMA_MAIL__USERNAME` |
| `mail.password` | `CMA_MAIL__PASSWORD` |
| `console.url` | `CMA_CONSOLE__URL` |

The six `mail` settings describe the SMTP server, the sender, the recipients and the sign-in. The seventh gives the address that the alerts link to.